Typing "update the doc" or "schedule a meeting" can be enough in Claude in Chrome, with no need to spell out every step. Short commands like these work because Claude comes with knowledge of how to get around popular platforms, among them GitHub, Gmail, Google Docs, Google Calendar, and Slack. In this Google Chrome extension, which is offered on paid plans, that built-in knowledge goes by the name enhanced site navigation.